**Q: Claude Haiku 5.5 seems to be thinking, but I can't see any of the reasoning text in the API response. How do I get it?**

That is the default behavior: Claude Haiku 5.5 leaves thinking text out of responses unless you ask for it, which is a change from Claude Haiku 4.5. To request it, set the `display` field inside the `thinking` request parameter, written `thinking.display`, to the value `"summarized"`. What comes back is summarized thinking, as the value's name says. If your application has no use for reasoning text, you can leave the setting alone, but responses can still begin with `thinking` blocks, so pick content blocks by their `type` field.